Marisol coordinates site visits for a small architecture practice and already uses Claude to draft itineraries. She wants to stop switching to other tabs each time a colleague needs somewhere to sleep near a project. Her question is whether hotel hunting can start inside Claude.

DirectBooker is a plugin made for this. It appears in the Claude marketplace at claude.com/marketplace/plugins/directbooker, where an "Add to Claude" link opens in a new tab. The listing sums up its purpose in one line: "Find great hotels, then book direct. Search, availability, and reservations." Those three words mark out its scope. It looks for hotels, checks whether rooms are open, and leads to a reservation. Booking direct means that the reservation is made with the hotel itself, on the hotel's official website, so Marisol would finish each booking there.